**Q: My Claude Code mod opens its pane with `focus: true`. I assumed that always grabs the keyboard, but sometimes it doesn't. Bug?**

It's working as designed. Claude Code grants `focus: true` only while the prompt is empty and nothing else has keyboard focus. If your pane opens while the user is typing, it leaves their keystrokes alone.

A pane, which is the sidebar or framed region a mod draws in, gets keyboard focus in three ways:

* The mod opens it with `focus: true` from a command or a press.
* The user presses Ctrl+X then Tab.
* The user clicks it. In the terminal, clicking needs fullscreen rendering.

So when the request isn't granted, the user can still move into the pane with one of the last two.